**Only settings a model accepts get tested**

An effort level or thinking setting enters a Claude API speed comparison for a given model only if that model accepts it, and the model enters only if the account can call it. The current Models Overview, Effort Parameter and Thinking documentation supply those facts for the current generation. The thinking options to check are on, off and up-front thinking off. Crossing the accepted values, with every other latency lever left as it is in the baseline, produces the model x effort x thinking grid of a measured latency search.